Small caps can be raised by rule while large ones wait for human judgment. A Claude Enterprise organization might encode that split as a policy: if the member's present cap, the `amount` value, falls below a chosen threshold, approve without review, and otherwise route the case to a reviewer. A job on a schedule carries out the policy in three steps, namely fetch what is pending, apply the rule, then approve or deny. The resource it works on is spend limit increase requests in the Spend Limits API.